No engineering background is needed to get a requirements and design spec from Claude; a product owner with access to Claude can run the work. That person's role is to review the spec, not to author it. Beforehand, the idea must exist as an `intent.md` proto-spec, and policies for brand, security, compliance and UX must be captured as skills. These conditions define the starting point of the requirements and design play in Anthropic's AI-native SDLC playbook.